`effortLevel: "ultracode"` in the TypeScript Agent SDK's `applyFlagSettings()` (streaming input mode only) requests `xhigh` effort with ultracode on. The value needs Claude Code v2.1.203 or later and isn't accepted by the `effortLevel` key in a settings file. The method's TypeScript declaration omits it, so pass both keys below for the same result. The `ultracode` key alone turns ultracode on at the session's current effort level, though before v2.1.284 it also set the level to `xhigh`.

```typescript
// q is the Query object returned by query()
await q.applyFlagSettings({ ultracode: true, effortLevel: "xhigh" });
```